**What exactly is a "Safety Case" on Bedrock, and is there a dashboard where I'd see one?**

On Amazon Bedrock, Safety Cases come only as files. A Safety Case is part of Enterprise Frontier Safeguards (EFS): when automated review finds possible misuse, a Case file appears under `review-cases/` in the bucket, and it lists the transcripts that were flagged.

Whoever holds the bucket, your platform or the end customer, should read those transcripts and investigate. The same party then saves a response under `review-responses/` within 7 calendar days of the Case's arrival. For alerts, set up S3 event notifications for `review-cases/` and `review-notices/` so that no Case goes unnoticed.